**`default-src 'none'` and the rest of the policy**

`default-src 'none'` begins the policy that a custom eval or hillclimb page in the `claude-api` skill's tooling places in a `Content-Security-Policy` meta tag:

```html
<meta http-equiv="Content-Security-Policy" content="default-src 'none'; script-src 'unsafe-inline'; style-src 'unsafe-inline'; img-src data:">
```

The page itself fetches no CDN scripts, fonts or images, and the policy stops embedded content from reaching the network either. Images are inlined as `data:` URIs. The result opens from `file://`, with eval data staying on the machine.